For a customer to see an insurance quote written in natural language, a Claude support chatbot needs details from the customer and a result from a tool. Claude gathers the details through questions that adjust to each answer and establish eligibility and the right quote. Next it requests use of the quote generation API tool with those details, and it turns the returned information into its reply. These steps form the quote generation flow in the car insurance example of the Claude customer support agent guide.